Two employees are being let go in the same week, one in Los Angeles and one in Brooklyn. Their HR business partner wonders whether both last paychecks follow one schedule.

The README of the `employment-legal` plugin in Anthropic's Claude for Legal uses this very contrast. It calls jurisdiction awareness, meaning attention to how rules differ from place to place, "the whole point" of the plugin. Its example is that California final pay is due on the last day, while New York final pay is due on the next regular payday.

The plugin learns which states and countries a company has employees in during its cold-start interview, `/employment-legal:cold-start-interview`. The README adds that the skills intentionally do not store rules such as final-pay timing; each rule is researched and cited at the time of review, and every output is a draft for attorney review.